Elena runs a small bakery and manages her recipe files with an AI assistant. Three add-ons that run on her computer look useful, but talk of signatures and attestations means little to her. She wants one rule that she can follow.

These add-ons are local Model Context Protocol (MCP) servers, programs that run with her account's access to files and the network. When unsure about provenance, meaning where a server comes from, the safe default has three parts: install only servers whose source code you can read, install only those whose publisher you can identify, and pin the exact version instead of `latest`.

One candidate has no readable source and another has no identifiable publisher, so Elena drops both. She installs the third at a specific version and plans to update it deliberately, since a pinned version stays vulnerable after a security advisory.